`mcp.lia.im` is the address that the Instagram connector connects to. That connector ships alongside two components, `configure` for connecting an Instagram account and `inbox` for handling direct messages and comments. Together the three make up the contents of the Instagram plugin listed in the Claude marketplace.